Fifty free hours per day, then $0.05 per hour per container: that was the pricing Anthropic stated on May 22, 2025 for running Python code in a sandbox through the Anthropic API. The 50 hours were granted to organizations, and the hourly charge applied only to additional usage. The feature priced this way was the code execution tool, then in public beta.